**Could someone show the actual terminal commands to turn a Claude Code plugin off, back on, and then remove it from a project?**

Here is the sequence for a plugin named `formatter` from a marketplace named `your-org`, run in your shell with no Claude Code session open:

```bash
claude plugin disable formatter@your-org
claude plugin enable formatter@your-org
claude plugin uninstall formatter@your-org --scope project
```

The first line disables the plugin and the second re-enables it. Neither passes `--scope`, so both act on the most specific scope whose settings already list the plugin. The third line uninstalls it at project scope. It needs `--scope project` because `uninstall` acts on user scope by default. Substitute your own plugin and marketplace names in the `<plugin>@<marketplace>` form.